`client.beta().organization().ip_allowlist()` is the beta resource in the Anthropic Rust SDK for an organization's IP allowlist. `retrieve(IpAllowlistRetrieveParams)` reads the allowlist by calling `GET /v1/organizations/ip_allowlist`, and `update(IpAllowlistUpdateParams)` changes it by calling `POST /v1/organizations/ip_allowlist`. Each of the two methods returns `BetaIpAllowlist` when the call is awaited.

```rust
// params: IpAllowlistRetrieveParams -> BetaIpAllowlist
client.beta().organization().ip_allowlist().retrieve(params).await
```